**Where can I see which endpoints the Claude apps gateway offers?**

I'm new to this. Our team runs the Claude apps gateway for Claude Code, and I'd like a list of its routes. Is there somewhere to look them up?

Ask the gateway itself. The Claude apps gateway is Anthropic's self-hosted gateway, and it serves a reference for its own endpoints at this route:

```
GET /protocol
```

The reference covers five areas of that gateway: sign-in, inference, managed settings, model discovery, and telemetry. It describes the Claude apps gateway specifically, so use it when you need that gateway's endpoints in any of those areas.